**A colleague told me that linking a Google Cloud project to Anthropic only works for the Google managed version of Claude. Is that true?**

No, it covers both versions. When you link a Google Cloud project to your Anthropic organization through the Verification Portal, the link applies to Claude Models on Google Cloud (Anthropic managed) and to Claude Models on Google Cloud (Google managed) in that project.

If you add the Anthropic managed platform after linking, refresh the project from the **Linked accounts** page. A refresh verifies the project again and links its new Claude Platform organization to yours. You can't reverse that link yourself, so check for reasons to wait beforehand. **Refresh** is available only for projects linked with the standard setup steps. Coverage also isn't approval: your organization still needs approval for each program.